The /chronology skill of the litigation-legal plugin, in Anthropic's anthropics/claude-for-legal repository, does not guarantee that the timeline it produces is complete. Its stated reason is that "A chronology is only as good as the sources." As an example, the skill describes an eDiscovery production that is still ongoing, with only 20% landed; the chronology then reflects just that portion. The skill tells Claude to name the limitation.